During a tabletop game night, an app acting as rules referee sits idle while players finish a round. Its developer keeps the cached rulebook alive by sending a dummy question and discarding the reply, and would prefer no reply at all.

A request with `max_tokens: 0` does that job for the 5-minute prompt cache. Anthropic measured it on October 20, 2026, on Claude Fable 5.1, Claude Opus 5.5, Claude Sonnet 5.5, and Claude Haiku 5.5, three times per model, with a 10,000-token system prompt. Sent 4 minutes after the cache write, the request returned no output, read the whole entry, and wrote nothing. A request 8 minutes after the write still read the whole entry. Without the refresh, that 8-minute request read nothing and wrote the prefix again, all 12 times.

On those models, the app can replace its dummy question with a `max_tokens: 0` request 4 minutes in.